**Audit walkthrough: finding gaps in end-customer attribution on the Claude API**

Suppose a document-drafting platform registered user profiles some time ago and now wants to check its work. User profiles (`/v1/user_profiles`) exist for code that serves end customers, whether a platform, a gateway or resold API access. Each customer is registered once and its requests are tagged, which allows a safety enforcement action to fall on that customer instead of the whole organization. The audit turns up three findings.

**Finding 1: a nightly job sends untagged requests.** The interactive path sets the `anthropic-user-profile-id` header, but an overnight summarizer built with a raw HTTP client does not. Requests without a profile aren't attributed to any customer. The header is needed on every request made for a customer, and code that uses an SDK or the CLI passes the `user_profile_id` argument instead, in that SDK's casing.

**Finding 2: one client firm has forty profiles.** Signup code called `POST /v1/user_profiles` for each employee. A customer company should have one profile. Since creation isn't idempotent, the fix is to keep the returned `uprof_` ID on the customer record and reuse it.

**Finding 3: some Amazon Bedrock calls return 400.** On Bedrock the ID travels as a top-level `user_profile_id` body field rather than as a header, and only certain models and endpoints take it. Sending it elsewhere can produce a 400, so the code should add it only where it is accepted. Bedrock has no profile endpoints of its own: profiles are created in a Claude API organization (or one on Claude Platform on AWS), and the AWS account is linked to it before any ID is sent. A successful Bedrock response doesn't confirm that the ID matches a profile.